# Pull Request: Add a Claude Wrapper to the Support Ticket Router (Python SDK)

**What changes.** This adds one function that sends a support ticket to Claude Haiku 5.5 through the Messages API and returns a summary plus an intent, the category label used for routing. It follows Anthropic's deployment example.

```python
import re
import anthropic

client = anthropic.Anthropic()
DEFAULT_MODEL = "claude-haiku-5-5"


def classify_support_request(ticket_contents):
    # Prompt shortened for review
    classification_prompt = f"""You will be acting as a customer support ticket classification system.
        <request>{ticket_contents}</request>
        […]
        """
    message = client.messages.create(
        model=DEFAULT_MODEL,
        max_tokens=2048,
        output_config={"effort": "low"},
        messages=[{"role": "user", "content": classification_prompt}],
        stream=False,
    )
    if message.stop_reason == "refusal":
        raise RuntimeError("Claude declined to classify this ticket.")
    # […] read the text, extract summary and intent with re.search
    return summary, intent
```

**Order of work.** The function builds the prompt, calls Claude, stops if the request was declined, pulls the summary and intent out with regular expressions, and returns the pair.

**Request settings.** The client and the model name are created once at module level, outside the function. Each call allows up to 2048 tokens through `max_tokens`, sets effort to `low` in `output_config`, and passes the prompt as a single user message.

**Notes for callers.** A declined ticket surfaces as a `RuntimeError`. The `stop_reason` test runs ahead of all text handling, because a response that Claude declined contains no complete text for the parser to work on.

**Signature choice.** Our queue has been sorted by hand until now, so the example signature fits: a `ticket_contents` string goes in, and two values come out. The billing team runs a traditional ML automation for its tickets. When that team adopts Claude, its wrapper should match the signature of the existing automation instead of copying this one.